The feature-flag extension of the Sentry autofix quickstart (anthropics/claude-quickstarts) gives the Managed Agents agent a second custom tool. Through it the agent asks to turn off a LaunchDarkly flag for the broken code path while the pull request waits for review. The tool stays host-side like `open_pull_request`, meaning the host server answers the call. The flag key is fixed in config, and the host waits for a person to approve, through a Slack button or a CLI prompt, before it calls LaunchDarkly.